Someone who keeps transactions in a Tiller spreadsheet and wants to ask Claude about their spending needs a way for Claude to reach that data. The Claude marketplace lists a plugin for this purpose. It gives Claude access to the transactions in the user's Tiller spreadsheet, so that spending questions can be put to Claude directly. The plugin is named Tiller, the same name that the spreadsheet carries.